**Updating the key policy ahead of a workspace launch**

*Next week we add a new Claude Platform on AWS workspace to our shared KMS key, whose policy allowlists workspaces. I'd like the policy change merged today. Where do I look up the future workspace's identifiers?*

They don't exist yet. A workspace on Claude Platform on AWS gets its compartment ID and its ARN at creation, and those are the values a key policy lists. For a customer-managed encryption key (CMEK) whose policy lists workspaces, use this order:

1. Create the workspace without the key.
2. Edit the key policy, adding the workspace to each list it has.
3. Attach the key, which can't be undone.

The compartment ID appears under **Encryption key** on the Claude Console's Data retention page once you select the workspace.